**Picking an API when code must parse the answer**

If the next step in a pipeline breaks on a missing field, Claude's reply needs to conform to a schema, and the API that carries the request decides whether this is possible. Any Claude model can do it when called through the Messages API. The same capability, named structured outputs, is not available in Managed Agents, so a design that depends on it has to make those calls through the Messages API.